The project tagging workflow in the Admin API, part of the Claude Enterprise project tags beta, runs in this order:

1. Look up the tag key, the category such as `cost_code`.
2. Add your value, such as `CC-4410`, if the tag key needs it on its list.
3. Find the ID of the claude.ai project.
4. Set the tag on the project.

After that, reports count the project's usage under the value you set.